**Q: HIPAA is activated and the BAA is accepted on our Enterprise org. Claude Code in the terminal covered now?**

Those two steps alone don't cover it. For Claude Code (local mode) and Claude Cowork (local mode) to fall under Anthropic's Business Associate Agreement (BAA), the Claude Enterprise Primary Owner must also apply the HIPAA configuration to both products. This is on top of activating HIPAA compliance under "Data and privacy" in organization settings and accepting the BAA.

"Local mode" means a session that runs on a member's own computer: Claude Code in the terminal, Claude Code in the Code tab of Claude Desktop, or Cowork in Claude Desktop. The HIPAA configuration is the organization setting that brings those sessions under your BAA.